A data engineer at a retailer wrote an export of the connectors that employees have asked for in claude.ai. It always yields exactly 20 rows, although the team believes there are far more.

The export is reading only the first page. List Connector Requests (`GET /v1/organizations/connector_requests`) is paginated: `limit` sets the page size, with a default of 20, a minimum of 1 and a maximum of 100. Each response holds a `data` array of Connector Requests and `next_page`, which is a string or null. To continue, she passes that string as `page`, an opaque cursor that she should send back unchanged.

```bash
curl "https://api.anthropic.com/v1/organizations/connector_requests?limit=100&page=$NEXT_PAGE" \
    -H 'anthropic-version: 2026-10-21' \
    -H 'anthropic-beta: ce-connectors-2026-09-16' \
    -H "Authorization: Bearer $ANTHROPIC_API_KEY"
```

Here `$NEXT_PAGE` holds the previous response's `next_page`. The Connectors API is in beta, requires the header shown, and is available to Claude Enterprise organizations only.